An operations analyst at a hedge fund receives the administrator's valuation of the fund and finds that it doesn't match the firm's own number. She needs to find where the two diverge and have an explanation for each gap.

Anthropic's guide "The AI investment firm" covers this as checking the administrator's net asset value (NAV), and it divides the job between code and agents. Code does the reconciliation, comparing positions, prices, accruals, and fees against the administrator's NAV. Each mismatch that turns up is a break, and agents propose a root cause for each one.

The analyst therefore gets the breaks from code, with a proposed cause from an agent for every break. The guide lists a shadow NAV calculation checked against the administrator's as one of the good places to start in fund finance, along with the month-end close.